A vault is the Claude Managed Agents object that holds credentials for MCP (Model Context Protocol) servers. An agent that uses an MCP server records only the server's name and URL and carries no auth at all. The two halves meet when a session starts: the session attaches the vault or vaults that hold credentials for the agent's MCP server URLs. In the Claude PHP SDK, where Managed Agents sits under `$client->beta`, that attachment is the `vaultIDs` argument.

```php
$session = $client->beta->sessions->create(
    agent: $agent->id,
    environmentID: $environment->id,
    asyncTools: ['type' => 'enabled'],
    vaultIDs: [$vault->id],
);
```